An organization's Claude data is delivered as an emailed download link, sent to the address tied to the requesting account once the export has been processed. Generation can take a little time, so the message may not appear immediately. To trigger it, the Primary Owner of a Team or Enterprise plan opens Claude Desktop or the web app, goes to Organization settings > Data and privacy, and clicks "Export Data."